The prerequisites for offering Enterprise Frontier Safeguards (EFS, beta) to your own customers on Claude models on Google Cloud (Google managed) include these accounts and roles:

- An Anthropic organization on the Claude Console, created as a company and not through Google Cloud Marketplace.
- The Organization Admin role in that organization.
- A Google Cloud project in which you hold the Owner role, which carries no production traffic and is used only for end customers with EFS.

Talk to your Anthropic account team first if you use domain-restricted sharing or VPC Service Controls.